# Decision Guide: Which Claude Code Control Fits the Need

Claude Code 2.1.296, released October 9, 2026, added or refined several controls for workflows, subagents, retries and transcripts. Match the need to the control.

| Need | Control | Kind |
|---|---|---|
| One model for all workflow agents | `CLAUDE_CODE_WORKFLOW_SUBAGENT_MODEL` | Environment variable |
| Longer waits after 529 responses | `CLAUDE_CODE_OVERLOADED_RETRY_MAX_DELAY_MS` | Environment variable |
| Earlier compaction in one subagent | `autoCompactWindow` | Frontmatter or `--agents` field |

**If workflow agents should share a model,** set `CLAUDE_CODE_WORKFLOW_SUBAGENT_MODEL`. Its scope is narrow: every workflow agent runs on the chosen model, and subagents outside workflows keep the models they already have. It is the wrong tool for changing an ordinary subagent's model.

**If requests come back overloaded,** set `CLAUDE_CODE_OVERLOADED_RETRY_MAX_DELAY_MS`. An overloaded request has status 529, and backoff is the wait between retries. The variable sets a longer maximum delay for that backoff.

**If a subagent should condense its conversation sooner,** use `autoCompactWindow`. It is a field, placed in the subagent's frontmatter or in an `--agents` definition, and it lets that subagent auto-compact earlier than the main conversation's window.

**If you use `CLAUDE_CODE_TRANSCRIPT_LOCAL_GC` and a large transcript stays the same size,** that can be intended. Version 2.1.296 did not introduce this variable. It improved it so that a large transcript file was no longer rewritten when the rewrite would free less than 10% of the file.